**Deciding what to hand off and what to check**

Knowing what AI is trained on, and knowing that it can sound sure of itself while being mistaken, gives a teacher grounds for sorting their work. The teacher can pick out one task to pass to AI and one task where they will verify the result. Naming that pair is the reflection prompt of the Claude Academy lesson "AI capabilities and limitations," which is part of the course AI Fluency for K-12 Educators.